Search plus fetch, meaning the web search and web fetch tools enabled together in one Claude Messages API request, handles research tasks from discovery to write-up. Given "Find recent articles about quantum computing and analyze the most relevant one in detail", `claude-opus-5-6` first uses web search to find relevant articles. It then selects the most promising results, uses web fetch to retrieve their full content, and provides a detailed analysis with citations.